An object with `type: "listener_notification"` arriving at the notification callback in the email-agent demo (Anthropic's claude-agent-sdk-demos repository, TypeScript) came from a listener, a script that reacts to email events. Besides the type, it carries `listenerId`, `listenerName`, `priority`, `message` and an ISO-format `timestamp`. A `priority` of `"normal"` may simply be the default, applied whenever the listener chose none. The object is produced by the listener's call to `context.notify`, which here overrides that default:

```typescript
await context.notify("Notification message", {
  priority: "high"
});
```